Commuters rely on a transit-alerts app whose agent reads service notices from exactly two operator websites. Both addresses are fixed, and the developer wants to know where to write them down.

Claude Managed Agents has two places for them. Once `web_fetch` (the tool that reads a URL) is set to `enabled: true`, sites known in advance go in that tool's own `allowed_domains` setting. The same applies to `web_search`, the tool that finds pages.

The second place depends on the environment, which configures the sandbox. Under `limited` networking, the two operator sites must also be added to the environment's `allowed_hosts`. If that list names no hosts, the web tools return no page or search result.

One side effect deserves attention: a site in `allowed_hosts` is opened to the sandbox as well, not just to the web tool.